**Q: We're passing our PPC work to someone else. Does the Automations.app paid media plugin have anything for that, and what would it cover?**

It does. The PPC & Paid Media Skills - Automations.app plugin, listed in the Claude marketplace, includes a skill called `ppc-agency-handoff`. It prepares a handoff of PPC (pay-per-click) work, and the listing says that this can be either an agency handoff or an in-house one. Four things are covered in what the skill prepares: permission, ownership, quality controls and decision history. The name mentions an agency, but Automations.app describes `ppc-agency-handoff` as applying to in-house PPC handoffs as well.